A wrong article is worse than no article: that principle is the reason given for maintaining a knowledge base aggressively. The instruction, worded "Maintain aggressively", sits in a list of knowledge base writing best practices within /kb-article, the skill in Anthropic's customer-support plugin that has Claude turn resolved support issues and common questions into help articles.